A help desk product written in Java gives every incoming ticket to an AI agent. Its developer wants ticket number ten thousand handled with the same instructions and tools as ticket number one, and he wonders whether he has to describe the agent again each time.

He does not. In Claude Managed Agents (beta), agents are persistent: an agent is created once and afterwards referenced by ID. With the Anthropic Java SDK, the pattern has three parts. First, call `client.beta().agents().create` one time, setting the model, system prompt and tools. Second, store the ID of the returned agent, read with `agent.id()`, somewhere the application can find later. Third, pass that stored ID to every subsequent `client.beta().sessions().create` call through `.agent(...)`.

For the help desk, each ticket opens a new session, and all those sessions point to the single stored agent ID.